**Q: Haiku 3 is shut off, fine. I was going to swap in Haiku 3.5 as the smallest possible jump. Any reason not to?**

That swap won't help, because Claude Haiku 3.5 is retired too. In fact it went first: `claude-3-5-haiku-20241022` was retired on Feb 19, 2026, and Claude Haiku 3 (`claude-3-haiku-20240307`) followed on Apr 20, 2026. The suggested model in place of either one is Claude Haiku 5.5, with the ID `claude-haiku-5-5`.

Those statuses and dates cover the Claude API, Claude Platform on AWS, Claude Models on Google Cloud (Anthropic managed) and Microsoft Foundry. Amazon Bedrock and Claude Models on Google Cloud (Google managed) set their own schedules. When you move, note that Claude Haiku 5.5 returns a 400 for assistant prefill and for `budget_tokens`.